To tilt practice questions toward a professor's known hobby horses, a law student records them in the class notes kept in `~/.claude/plugins/config/claude-for-legal/law-student/CLAUDE.md`. The weighting can then reflect them; otherwise the predictions rest on general patterns. The step is needed because predicting jurisdiction-specific niche questions is something the `cold-call-prep` skill, in Anthropic's claude-for-legal Law Student plugin, says it does not do.